**Messaging a running subagent and switching fast mode from the browser**

Noor follows a long refactoring session from her browser while away from her desk. A subagent, a helper agent handling part of the task, is heading the wrong way, and she wants to tell it so directly. She would also like quicker replies without walking back to her computer.

The Claude Code 2.1.345 release (December 10, 2026) covered both wishes. It added a message box to a running subagent's panel in most new cloud sessions and Remote Control sessions. For Remote Control, that box needs Claude Code v2.1.339 or later.

It also added the Fast mode switch for Remote Control to the model menu at claude.ai/code. The switch is shown in sessions where fast mode is available and requires Claude Code v2.1.340 or later. If either control is missing, Noor checks her version with `claude --version`.